**Listed as available, yet already installed somewhere**

A consultant who juggles several client repositories runs `claude plugin list --json --available` in one of them and is surprised to find, in the `available` array, a plugin she knows she installed. Claude Code puts a marketplace plugin there when it isn't installed at all, and also when it is installed only for other projects.

Two boolean fields separate those cases, both requiring Claude Code v2.1.349 or later. `onlyInOtherProjects` is present and `true` when the plugin's installs all belong to other projects. `notInSettings` appears whenever `onlyInOtherProjects` does. It is `true` when no settings that apply in the current project turn the plugin on or off, and `false` otherwise.

Her entry shows both as `true`: the plugin is installed for another client's project, and nothing that applies in this repository enables or disables it.